Scope augmentation is the SEP-2207 guideline that lets a Model Context Protocol (MCP) client add `offline_access`, the scope for explicitly requesting a refresh token, to the list of scopes it received from the resource server. The client MAY do this before making authorization requests when it wants a refresh token, can store one securely, and finds `offline_access` in the `scopes_supported` field of the Authorization Server metadata. Requesting the scope does not guarantee a token. SEP-2207 was created on 2026-02-04 and is Final, and the current MCP specification is the authority on requirements.